**Is the customer's reply complete?**

Count the values when a customer replies with their new key for Enterprise Frontier Safeguards (EFS) on Claude Platform. Three are expected from one cloud: a vault URI, a key name and a tenant ID, which together describe a key in Azure Key Vault. The other two clouds need a single value each. A full resource name identifies a key in Google Cloud KMS, and an ARN identifies a key in AWS KMS.